What to promote comes first on the page, followed by why each product was picked, with the supporting numbers in tabular-nums, and a channel call for every push. Claude is told to render a 30-day content brief this way, as a house-style HTML page, unless the owner's stored output preference names another form. The format is called the visual artifact, and it is the default for the content-strategy skill in Anthropic's Small Business plugin.